A substitute covering sixth-grade reading wants to know how the students' handout is ordered before passing it out. Anthropic's `k12-lesson-plan-creation` skill (GitHub repository anthropics/k12-teacher-skills) gives a starting layout for English language arts student pages, which is meant to be adapted:

```
sections:
  "Before you read"        from_shared:anchor_task ; answer_box if a written prediction
  "Text"                   from_shared:passage   (omit when the text isn't reproduced)
  "Read and respond"       for each question k:
                             group[ {type: from_shared, key: qk, label: "k"},
                                    answer_box ]
                           page_break
  "<exit heading, kid-facing>"     group[ from_shared:exit_ticket, answer_box ]
```

The `from_shared` references pull content registered in `lesson.json`. "Before you read" carries the opening task, with an `answer_box` if students write a prediction. "Text" is omitted when the text isn't reproduced. "Read and respond" groups each numbered question with an `answer_box`. After a `page_break`, a kid-facing heading groups the exit ticket, the lesson's closing check, with its own `answer_box`.